At a fintech startup, API keys are generated on demand by an internal script and expire quickly. The infrastructure engineer there wanted Claude Code to pick up new keys during long sessions without developers copying them in.

Claude Code 0.2.74 (April 18, 2025) added support for refreshing dynamically generated API keys through `apiKeyHelper`. The refresh used a TTL (time to live) of 5 minutes. A later release, 0.2.117 on May 17, 2025, introduced an environment variable named `CLAUDE_CODE_API_KEY_HELPER_TTL_MS`.

While reviewing 0.2.74 for rollout, the engineer noted a second change in what Claude could do: the Task tool became able to perform writes and run bash commands. He included that point in the upgrade notice so developers knew about the Task tool's wider abilities.